Andre manages accounts for an inventory tool. This afternoon he finished a call with one retailer that produced a list of action items, and this morning he told another retailer that a bug can't be fixed. He wants to put the right reminders on his calendar.

The `/draft-response` skill of the customer-support plugin, in Anthropic's knowledge-work-plugins repository, includes a follow-up cadence (a table of when to check back) that covers both. For post-meeting action items, it says to send notes within 24 hours and then check again at the deadline. After delivering bad news, it says to follow up in 1 week to check on impact and sentiment. General check-ins have no fixed interval and happen as needed for ongoing issues.

Andre sends the call notes within 24 hours, marks the deadline, and sets a 1-week reminder for the second retailer.